Someone can belong to a group that a classic Claude project was shared with and still be shut out. The cause is that they aren't a member of the project's organization: groups may reach across child organizations, while shared projects don't. Conversely, a group that isn't visible to a member's organization doesn't stop that member from opening a project once it has been shared with the group, since visibility only decides who finds the group in the picker. Both rules belong to project sharing with groups, a beta feature of Enterprise plans.